A document-translation pipeline logs two things per job: why Claude stopped and how many tokens it wrote. The first column fills correctly, but the token column is always undefined. The developer parses the Claude API stream over raw HTTP and reads both values from the same nested object.

Both values do arrive in the `message_delta` event of the Server-Sent Events (SSE) stream, at different depths. `stop_reason` is inside `delta`, whereas `usage` sits at the top level of the event, beside `delta`:

```
event: message_delta
data: {"type":"message_delta","delta":{"stop_reason":"end_turn"},"usage":{"output_tokens":12}}
```

With the `data:` line parsed into a variable named `event`, the correct paths are `event.delta.stop_reason` and `event.usage.output_tokens`. For the event above they yield `end_turn` and 12. Changing the token lookup from `event.delta.usage` to `event.usage` fixes the log.